**Q: My Claude plugin loads fine without a README or license. Can I submit it to Anthropic's directory as it is?**

No. A plugin loads without either one, but the directory requires both. For the license, set the `license` field in `.claude-plugin/plugin.json` (for example, `"license": "MIT"`) or add a `LICENSE` file to the plugin folder. One or the other is enough. The README must be at least 40 words, and words inside code blocks don't count.

When you submit, the developer portal validates the plugin's manifest, README, license, and scripts. Keep the plugin pre-submission checklist open while you write, because building with those checks in mind means that validation passes the first time.